The library marketplace of a Claude Enterprise organization comes into being with the first plugin upload, and the Compliance API Activity Feed logs that as `marketplace_created`. Two actions share `marketplace_updated`: altering a marketplace's default installation setting, which the Plugins API can do, and an owner or administrator starting a synchronization in claude.ai. Deleting a marketplace along with its plugins in claude.ai leaves no event for each plugin, only `marketplace_deleted`.